The Holiday 2026 promotion's limit reset, a one-time clearing of Claude's five-hour and weekly usage, is found in **Settings > Usage**. That location holds for Claude on web, desktop and mobile. Users who have usage credits turned on may not be offered the reset at the moment they reach a limit, but those who have a reset can still open **Settings > Usage** and use it there by December 24, 2026 at 11:59pm PT.